**`forceLoginOrgUUID` in the Claude Desktop policy**

`forceLoginOrgUUID`, set in the Claude Desktop policy, restricts which claude.ai organizations can sign in to the app. It needs Claude Desktop v1.2581.0 or later. The value is your claude.ai organization ID, which claude.ai admin settings display, and Claude Code's own `forceLoginOrgUUID` setting takes that same ID. On Linux, `/etc/claude-desktop/managed-settings.json` with only this key looks like this, with the placeholder replaced by the real ID:

```json
{
  "forceLoginOrgUUID": "xxxxxxxx-xxxx-xxxx-xxxx-xxxxxxxxxxxx"
}
```